Twenty stale marketplace entries per run is the default ceiling, set by the `max-bumps` input. Each of those entries earns a new pin in `marketplace.json` only if a clone at the new upstream SHA passes `claude plugin validate`, the same test applied in `validate-plugins` step 30. An entry that fails keeps its old pin, and the run summary lists it as skipped. This validate-then-update step belongs to the `bump-plugin-shas` GitHub Action in the anthropics/claude-plugins-community repository.